Workforce Identity Federation sign-in skips the Google consent screen in Claude Models on Google Cloud (Anthropic managed): people who sign in that way don't get the screen that asks them to allow the Claude Console. For everyone else, the screen still has a narrow reach. It concerns the Claude Console only, and it doesn't apply to API calls or SDK calls made from your own code.